**Our agents run on Claude Managed Agents, and a Safety Case flagged one of their messages. Where's the session ID?** I can see `message_id` and `model` under `details`, but nothing about a session there.

Go one level deeper. On Claude Platform, read the session's ID from `details.content` in the message read that the beta Safety Cases API returns, the same way you would read it from a Transcript file.

Plan for a second path too. Some flagged messages from sessions on Anthropic's Claude Managed Agents service return a 404 error when you read them. For those messages, get the session's ID from the Transcript file in the workspace's Case bucket, the bucket where Anthropic writes that file.